**How long do Managed Agents transcripts stick around if I never touch them?**

They stay until you delete them. A session in Claude Managed Agents (beta) is a stateful resource, and its transcript persists with it. Cleanup is therefore your job: save the events you want in your own logs, then delete the sessions you have no more use for.

Zero data retention (ZDR) doesn't change this for most setups, because Managed Agents is not eligible for ZDR. There is a single exception, which is self-hosted Managed Agents under Legacy ZDR. Both parts are required, so a self-hosted sandbox without Legacy ZDR doesn't qualify.